**Is there some kind of AI training aimed at scientists on Claude Academy? How big a commitment is it?**

There is. AI Fluency for Scientists, currently in beta on Claude Academy, is a structured program that teaches scientists to approach their work in an AI-fluent way. It runs to 40 lessons and takes roughly 3 hours in total. One limit to know before starting: the course offers no completion badge, so finishing all 40 lessons does not earn you one.